**Q: I came across Nevis in Anthropic's customer stories. What kind of company is it, and who uses it?**

Nevis, also called Nevis Wealth, is an AI platform for wealth management. It helps financial advisors automate their administrative tasks end-to-end. Its customers are wealth management firms in the US, and the Registered Independent Advisors it supports collectively manage more than $50 billion in client assets. That figure describes the assets managed by firms using Nevis. Anthropic's case study lists Nevis as a small financial services company located in Europe, and it names the Claude Platform as the product Nevis uses. The company is therefore based in Europe while serving advisors in the US.